Amara manages a university help desk that gets questions about tuition, housing and course registration. She wants one AI entry point that sends each question to the right expert agent and returns a single answer, and she asks her developer how the entry point would pick.

In Anthropic's guide "Building Effective AI Agents," this is a hierarchical, or supervisory, multi-agent system. A supervisor agent analyzes each incoming request, routes it to role-specific specialist agents, and synthesizes their responses. The specialists, called subagents, are treated as tools, and the supervisor uses a tool-calling model to decide which agent tools to invoke. Amara's developer would expose the tuition, housing and registration agents as tools, and the supervisor would call whichever ones a question needs before combining the results.